**Security embargoes and MCP hard-freeze records**

MCP's existing security reporting and disclosure process governs security-sensitive details of changes made during hard freeze, the final month before a Model Context Protocol specification release. SEP-3398, a process proposal accepted 2026-10-14, defers to that process and adds how the paperwork is handled. While an embargo is in place, the decision and validation record for the change stays in the restricted channel. It is published once disclosure permits.